**Design note: monitoring Agent Skills deployed through the Claude Skills API**

*Context.* Our platform team uploads Agent Skills (instruction directories built around `SKILL.md`) through the Skills API. We need to know which Skills are in use and whether they still perform well.

*Constraint.* The Skills API does not currently provide usage analytics. Tracking has to come from our own application.

*Decision 1: log at the application level.* The service that sends Claude API requests will record which Skills each request includes. A request supports at most 20 Skills, so these logs also show when a role is nearing that ceiling. A role that needs more would lead us to merge narrow Skills into broader ones or to route by task type to separate Skill sets.

*Decision 2: combine three signals.* We will follow usage patterns, gather user feedback and rerun evaluations on a periodic schedule. The reruns catch drift or regressions as our workflows and the models evolve.

*Decision 3: evaluate per model.* Because a Skill's effectiveness differs from one model to another, evaluations cover each Haiku, Sonnet and Opus model that we run.

*Decision 4: tie results to action.* Falling scores or a changed workflow trigger an update. No new version is promoted until it passes the full evaluation suite. Skills whose evaluations consistently fail, or whose workflow has been retired, are deprecated.